**Which keys go in a `tools` entry for my own function on a Managed Agents agent? Python, please.**

Four keys: `type` set to `"custom"`, then `name`, `description` and `input_schema`. This Python SDK call for Claude Managed Agents, which is in beta, shows them together:

```python
agent = client.beta.agents.create(
    name="Weather Agent",
    model="claude-opus-5-6",
    tools=[
        {
            "type": "custom",
            "name": "get_weather",
            "description": "Get current weather for a location",
            "input_schema": {
                "type": "object",
                "properties": {
                    "location": {"type": "string", "description": "City name"},
                },
                "required": ["location"],
            },
        },
    ],
)
```

The `input_schema` here declares one required string, `location`. Because this `tools` list holds only the custom entry, the resulting agent has `get_weather` and no built-in tools such as `bash` or `read`. Those come from the `agent_toolset_20260401` toolset, which this request doesn't include. Your own code still runs `get_weather` when the agent calls it.